**Which session resources a self-hosted Managed Agents environment accepts**

A developer moving a Claude Managed Agents session from a cloud environment to a self-hosted one doesn't need a different way to attach persistent memory, since the procedure is identical for both. What narrows is the choice of resource types. Self-hosted environments take just one, `memory_store`, which references a memory store (a beta, workspace-scoped collection of text documents). This combination is unavailable on Claude Platform on AWS and on Claude Models on Google Cloud (Anthropic managed), where memory stores aren't supported for self-hosted sessions.